A teacher who receives a formative math check and its guide should find no curriculum, publisher, or research citation in either document or in the chat, and no item, context, or teacher note copied word for word from retrieved material. Claude may use curriculum guidance and data on student misconceptions behind the scenes to shape items and next steps, while the items themselves must be original. This requirement is the data-use guardrail in Step 4 of the k12-check-for-understanding skill from Anthropic's k12-teacher-skills repository.